A tenant administrator who feeds Claude for Government usage and estimated spend exports into a script has an encoding setting to check first. The files in question are those from the **Download CSV** menu on the tenant admin portal's beta **Analytics** page, including **By billing account**, **This table**, and **By organization, product, and model**. The script that reads them should be configured for UTF-8 with a byte order mark.